Finding a background session in Claude Code agent view by words depends on where the words appear. If they are in the result that the session reported, such as "merged", start the bottom input with `o:merged`; to list all sessions that have reported any result, type `o:` bare. If the words are in the session's name or in the first prompt it was given, such as "login", the filter is `n:login`, which `Ctrl+F` also reaches. The name filter needs Claude Code v2.1.287 or later. Agent view is a research preview, so its interface and shortcuts may change.